# Cache pre-warming does not work inside a Claude batch

Pre-warming writes a prompt cache entry for a later Claude request to use. In asynchronous batch processing, such an ephemeral entry would probably be gone by the time the follow-up request ran. For that reason the Message Batches API rejects the pre-warming setting, `max_tokens: 0`, with a validation error. The smallest value that a batched request accepts is:

```
max_tokens: 1
```